A successful response is weak evidence that sandbox code is safe to leave alone. Many of the Claude API calls that are restricted from sandboxes get accepted before December 14, 2026, so a test run can pass on a call that still has to be relocated. The trigger for action is simpler than any test: if code calls the Claude API from a `limited` cloud sandbox in Claude Managed Agents (beta header `managed-agents-2026-04-01`), follow the migration steps and move the affected calls before that date.